**Q: Values on a project tag key's list: which Claude API endpoint, and what order do they come back in?**

Use List Project Tag Values, a beta organization endpoint in the Claude API:

```
GET /v1/organizations/apps/project_tag_keys/{project_tag_key_id}/values
```

The values on the tag key's list are ordered by their lower-case form, so capital letters do not move a value ahead of or behind the others. That ordering differs from List Project Tag Keys, which sorts the keys newest first. The call applies to keys that use a list. For a tag key that accepts any value, the API does not list its values, and the documented error for that case is `tag_key_not_list` with HTTP status 400.